**The thematic sweep in idea-generation**

The thematic sweep in the idea-generation skill of anthropics/financial-services researches a theme and identifies its beneficiaries in five steps:

1. Define the thesis, for example "AI infrastructure spending accelerates through 2026".
2. Map the value chain to see who benefits directly versus indirectly.
3. Separate pure-play from diversified exposure.
4. Assess which names are already "priced in" versus under-appreciated.
5. Look for second-order beneficiaries that the market hasn't connected to the theme.